**Q: I run vendor reviews at a wealth management firm. Was there anything for me in Anthropic's October 20, 2026 session on Claude for Financial Advisors, or was it only about data handling?**

The announced agenda went beyond data handling. For the webinar "Claude for Financial Advisors: Your Cowork Security and Compliance Questions, Answered," Anthropic listed the documentation available for a firm's vendor diligence review as one of the things attendees would learn about. The same agenda item covered how protections differ from one plan to another. A separate item addressed audit, logging and supervision options, framed as those "available today," meaning at the time of the October 2026 session. Client data handling and admin controls for connectors and plugins filled out the rest of the list.